**Get File Metadata on Microsoft Foundry**

On Microsoft Foundry, the Claude API's Get File Metadata request authenticates with an `api-key` header that holds the Foundry API key. The host name begins with the Foundry resource name and ends in `services.ai.azure.com`, and the path starts with `/anthropic` before `/v1/files/$FILE_ID`. The `anthropic-version` header is set to `2026-10-21`.

```bash
curl https://$ANTHROPIC_FOUNDRY_RESOURCE.services.ai.azure.com/anthropic/v1/files/$FILE_ID \
    -H 'anthropic-version: 2026-10-21' \
    -H "api-key: $ANTHROPIC_FOUNDRY_API_KEY"
```